**ID token is valid. How do I tell a brand-new person from an existing customer in connector sign-up with Claude, and what happens for the new one?**

Search by `sub`, the identifier that your OAuth app gives the person, and fall back to the email address only after that. An email match isn't always enough alone, because it can require the person to log in first. When both searches come up empty, present your privacy policy and your own terms before you create the account. Any sign-up steps follow in the same browser session. Keep them brief: Claude's request for access to the account lasts 30 minutes. Signing in with Claude is in beta and might not be suitable for production use.